Claude Code and the Claude Platform both appear on Anthropic's Claude for Nonprofits page. According to that page, Claude Code is the coding tool that developers at Code the Dream and Direct Relief use, and nonprofits with data and tech teams can use it to clean up datasets, update older systems or build dashboards. The Claude Platform lets nonprofits build new tools and services, like a curriculum coach for teachers or round-the-clock support for patients.